To tidy up a brewery's tasting-notes generator, a developer wrote a function that tacks `-v1:0` onto every Claude model name bound for Amazon Bedrock. It matched the Claude Haiku 4.5 entry, and she now plans to add Claude Opus 4.6 and Claude Sonnet 4.6.

One ending will not serve all three, because Claude model IDs on Amazon Bedrock show three suffix patterns:

```text
anthropic.claude-haiku-4-5-20251001-v1:0
anthropic.claude-opus-4-6-v1
anthropic.claude-sonnet-4-6
```

The first line is a dated model from before the 4.6 generation on the `bedrock-runtime` endpoint, and those IDs end in `-v1:0`. Claude Opus 4.6 ends in `-v1` and is the last Bedrock ID to do so. Anthropic dropped the suffix starting with Claude Sonnet 4.6.

Storing each ID whole is simpler than generating endings. Calls on `bedrock-runtime` also need an inference profile prefix, such as `global.` or `us.`, at the front.